**Q: Lite builder vs. full viewer for claude-api skill eval reports: how big is each, and can either one go in the repo?**

The lite builder is a single file, `build-report-lite.mjs`, at 15 KB with no dependencies. The full viewer is `build-report.mjs` together with its `lib/` directory, about 1 MB in total. Both build the `report.html` for an eval created with `/claude-api build-eval`.

Either can be copied into the committed eval directory, with one condition on the larger one: the full viewer can be bundled only when it is actually on disk. Look in the skill's `shared/evals/report/` folder. If `build-report.mjs` isn't there, the lite builder is the one to copy. If it is there and you choose it, take `lib/` as well, since the viewer consists of both.